**SEP-2149: communication channels for MCP groups**

SEP-2149, the Final Model Context Protocol (MCP) governance proposal created 2025-01-15, assigns two channels to all Working Groups and Interest Groups. A Discord channel named `#{name}-wg` or `#{name}-ig` handles quick questions and coordination, with responses on a best-effort basis. GitHub Discussions handles long-form technical discussion and is triaged weekly. In addition to Discord, a group can establish its own category in GitHub Discussions, and its Leads are granted the roles needed to manage and moderate discussions. Changes after finalization are not reflected in the SEP.